**Q: Does Anthropic's AI-native SDLC playbook use markdown files as the handoff at every single stage? That was my impression.**

Only in the early ones. In the playbook's version of the software development lifecycle (SDLC), every stage commits an artifact to version control for the next stage to read, but the kind of artifact changes. For the early stages, `.md` files such as `intent.md` and `spec.md` are the predominant artifact. The stated reason is that a product owner and an agent can both read and act on the same file. From the Build stage onward, the artifact is code and its records, for example the diff and its tests, or the PR with its review findings.